**Planning an agent with both the advisor tool and slow async jobs. Any restriction on which model advises?**

One. The advisor tool is supported alongside async tools on the Claude Messages API, but the advisor's `model` must itself support async tools whenever the request contains any of these:

- the wait tool, which Claude calls to pause until a result arrives
- a running result, a `tool_result` with `status: "running"`
- a late result, a later `tool_result` for the same call

If the advisor's model lacks support, the request returns a 400 error. Since declaring the wait tool in `tools` is enough to trigger the rule, it applies before any call has gone async. Check the advisor model's support when you pick it.